Aura Intelligence, a startup with limited engineering resources, valued Claude's ability to deliver high performance without extensive fine-tuning when it chose Claude in Amazon Bedrock. Technical leader Setareh Lotfi explained in Anthropic's case study: "We don't have as much engineering power these days. Something out of the box that solves the problem and doesn't need too many contexts and fine-tuning—that was the biggest evaluation gap."